# Where the Tokens Go When a Claude Request Changes Models

Server-side fallback is a beta Claude API feature (header `server-side-fallback-2026-07-01`) that passes a refused request to another model inside the same call. One response can therefore cover several attempts, and `usage.iterations` itemizes them.

Each model that declined gets an entry of type `message`, and the fallback attempt follows as `fallback_message`. Every entry has its own `model`, `input_tokens`, `output_tokens`, `cache_read_input_tokens` and `cache_creation_input_tokens`. An attempt that runs server tools produces more than one entry.

Take a request to `claude-fable-5` that is refused and then answered by `claude-opus-4-8`:

| Entry type | `model` | Input | Output |
| --- | --- | --- | --- |
| `message` | `claude-fable-5` | 535 | 0 |
| `fallback_message` | `claude-opus-4-8` | 412 | 264 |

The top-level `usage` in this response reads 412 and 264, the same as the second row. The 535 tokens of the declined attempt are visible only in `iterations`. The rest of the envelope also describes the model that wrote the message: `model` is `claude-opus-4-8`, `stop_reason` is `end_turn`, and `stop_details` is `null`.

Output can be billed without being delivered. When a model refuses partway through a non-streaming request, what it wrote is left out of `content` and the fallback model starts without it, yet that output is billed and shows in `usage.iterations`. A stream withdraws nothing that it already sent. Requests that enable Resumable Messages use different rules for which blocks stay in `content`.

One kind of turn has no row for the requested model at all. Under sticky routing, later requests in a conversation that set `fallbacks` go straight to the model that answered earlier. Such a turn lists a `fallback_message` entry and contains no `fallback` content block, so that entry is the dependable sign that a fallback model ran.